Plan usage for Claude Code is shared across every Claude Code surface you use, and you can check it from inside the Claude Desktop app. Open the Code tab and look either beneath the prompt box or at the bottom of the sidebar beside your name. The control found there is the usage ring, and a click on it displays your plan usage.